Priya maintains her team's Claude Code plugin marketplace, the catalog defined in `.claude-plugin/marketplace.json`. She wants to list a colleague's repository that has no `.claude-plugin/plugin.json`, and she is about to fork it just to add that one file so she can attach an MCP server configuration.

The fork isn't needed. When the plugin that Claude Code fetches has no `plugin.json` of its own, the plugin entry in `marketplace.json` serves as the manifest, the description of what the plugin contains. This holds whether the entry's `strict` field is `true` or `false`. Priya can write `mcpServers` directly in the entry, next to the required `name` and `source`, and it applies. The same goes for `lspServers`, `userConfig`, and `channels`. If the colleague later adds a `plugin.json`, that file becomes the manifest, and those four fields should be declared there.